Job postings drafted by a recruiting tool on the Claude API sometimes leave out the working hours. The developer is ready to spend an eval run on a fix but has no idea whether this happens in two cases or twenty.

Eval hill-climbing, the loop of changing the app and rerunning a fixed eval, has the analyzer subagent size the opportunity first. Its prompt says: "Say how many cases show the behavior and how much `<metric>` it costs across them - a fix can gain no more than that." The count comes from the train split, the only cases whose transcripts are read. Suppose 6 of 60 train cases omit the hours and each scores zero on a pass/fail metric. A perfect fix recovers at most 10 points on train, and the developer can weigh that ceiling against the eval's noise floor before running anything.